An instruction that must apply all the time, like "always use TypeScript's strict mode," needs to be present in each conversation you have with Claude Code. A skill is the wrong container for it, since skills are loaded on demand only when a request matches them. The file that Claude Code loads into every conversation, and the right place for such a rule, is CLAUDE.md.